**A teammate asked whether I still use her Claude Code plugin. Honestly, I don't remember. Can I look it up somewhere?**

Yes, your own Claude Code shows you, in four places:

- the `/plugin` panel
- `/skill-doctor`
- `/doctor`
- `/usage`

All four are commands that you type at the Claude Code prompt, in a session on your own machine. They differ in that respect from `claude plugin details`, the cost report, which runs in the shell. Your teammate has to ask because Claude Code records plugin usage on the machine of each person who installed the plugin and doesn't send it back to the author. Run the commands yourself and tell her what they show.